"I am faster without it" is probably an accurate statement when an engineer is talking about routine code. The comparison is worth making elsewhere: on test scaffolding, a legacy file, or a service the engineer does not know. Picking one tedious task and timing it once by hand and once with assistance gives a direct answer. Avoided work of this kind is where the Claude Code champion kit says Claude Code has the most leverage.